**Audio, links, and documents reach an Inference hooks server as text**

An audio transcript, metadata for a link, or text extracted from a document is the kind of file content a verdict server can inspect before inference starts, when such text is available. The prompt frame that Anthropic sends under Inference hooks, which only Claude Enterprise organizations have, holds no raw bytes for an attached file. The readable content goes in `text`, beside the original name or path (`file_name`), the `media_type`, and the original size (`size_bytes`). Look for these in an `attachment` block within a message's `content`.